The maker of a home-brewing recipe agent added a hop supplier's site so that the agent could read catalogue pages. Later, a script that the agent wrote downloaded a price file from that same site, which the developer had not expected to be possible.

Claude Managed Agents keeps one `allowed_hosts` list per environment under `limited` (deny-by-default) networking. It governs `web_search` and `web_fetch`, which run on Anthropic's servers, and it also governs the sandbox, the container where the agent's code runs. Adding the supplier's host for the web tools therefore opened that host to the script too.

Before listing a host for reading or searching, the developer should be comfortable with sandbox code reaching it. Needed sites go in `allowed_hosts` and the tool's `allowed_domains`. For jobs that need no web at all, both tools should be set to `enabled: false`.